**`response.content` in a browser use executor**

`response.content` holds all the content blocks of a Claude API response, and with the browser use tool (`browser_toolset_20260801`) it can include more than one `tool_use` block. The executor, your code that drives the browser, has to iterate over every one of them instead of assuming there is exactly one. It runs them sequentially, in the order they appear. Order matters because later calls usually depend on earlier ones, as when `read_page` follows a `navigate` call.